Turning off project sharing for a whole Claude organization, which Owners on Team and Enterprise plans can do, converts public projects to private. A public project is a classic project that everyone in the organization can view and use, so people who had access only because it was public lose that access. The change doesn't reverse itself: those projects stay private if the admin turns sharing back on.